**`failed_check_accepted_risk`: a pass without a passing check**

`failed_check_accepted_risk` is a `status` of automatic controls in the Claude Compliance API Security posture response. It means that the automatic check fails while an accepted risk is in effect, and it is rated `passed`. Three other automatic statuses share that rating, and in each the check itself succeeds: `passed` (the current value meets the recommended value), `matches_profile` (it equals the recommended value) and `exceeds_baseline` (it is stricter than the recommended value). Because all four carry the same `rating`, that field alone does not prove that the check passed.